Email, the inbox, quote requests and reviews are where a small business should find the questions for its FAQ-style pages, because made-up questions are recognizable as made up. Building a page around what customers really ask serves human and machine readers alike, now that people put their questions out loud. This recommendation appears in content_rewrite.md, the page-writing reference of the seo-ai-visibility skill in Anthropic's small-business plugin.